**Q: To filter connector usage by connector, must I know the exact lowercase stored name? I only know ours as "GitHub MCP".**

The display name works. On the Claude API's beta Get Connector Usage endpoint (`GET /v1/organizations/analytics/connectors`, for Claude Enterprise organizations with a `read:analytics` key), a `connector_name` filter matches case-insensitively, and a display name such as 'GitHub MCP' also matches its normalized stored form, 'github'. The stored form is equally valid:

```
GET /v1/organizations/analytics/connectors?date=2026-03-10&filter[]=connector_name:github
```

Some rows hold an opaque connector id in `connector_name` rather than a readable name. For those rows the filter also matches the connector's display name, which responses report in `connector_display_name`. Display names are not unique.